A newsroom tool uses an agent to format wire stories according to an uploaded set of editing rules. The rules have been revised several times, and an editor asks the developer which revisions exist so they can pick one to hold steady through election week.

The rules are a custom skill, a package of agent instructions, and each revision is a skill version. The Claude Platform Skills API lists the versions of one skill with:

```
GET /v1/skills/{id}/versions
```

For the skill `skill_abc123`, that is `GET /v1/skills/skill_abc123/versions`. The request is scoped to one skill by the ID in the path, whereas `GET /v1/skills` lists the skills themselves.

The list is useful because a skill reference in a Claude Managed Agents agent definition has a `version` field that takes either `"latest"` or a specific version number. The developer can set the chosen number there.